**I'm new to prompting. Is there a simple rule of thumb for how to begin a prompt to Claude?**

Two principles guide the first line of a prompt to Claude: clarity and directness. Together they mean writing in simple language that leaves no room for ambiguity about what you want Claude to do.

Clarity is about wording: plain terms and an exact statement of what you want. Directness is about structure: an instruction instead of a question, beginning with an action verb. A line such as "Generate a one-day meal plan for an athlete that meets their dietary restrictions" satisfies both, while "What should this person eat?" leaves the task open to interpretation.